An insurance adjuster's assistant on Claude Sonnet 5 shows uneven session costs: cheap on quiet days, expensive when phone calls keep interrupting the work.

The setting to examine is prompt cache duration, the time a stored prompt prefix stays reusable. Anthropic measured a 20-issue triage job on Claude Sonnet 5, at a cache-read price of $0.20 USD per million tokens:

| Turns paused | 5-minute cache | 1-hour cache |
| --- | --- | --- |
| None | $0.60 | $0.70 |
| 5% | $0.69 | $0.70 |
| 10% | $0.99 | $0.71 |

These are costs per session in USD. The 1-hour setting stayed nearly flat, while the 5-minute setting rose with interruptions. The tie at 5% arose because that draw's pauses fell on small prefixes, so it doesn't mark the break-even, which was about 3.3% of turns. For frequently interrupted adjusters, the 1-hour cache fits better than the 5-minute one.